`client.messages.create`, called on an `AnthropicVertex` client from the Anthropic Python SDK, sends a basic request to Claude through Google Cloud's Vertex AI. The call names a model, sets `max_tokens` as a limit on response length, and supplies a list with one user message:

```python
from anthropic import AnthropicVertex

client = AnthropicVertex(region="global", project_id="your-project-id")
model = "claude-haiku-4-5@20251001"

message = client.messages.create(
    model=model,
    max_tokens=1000,
    messages=[
        {
            "role": "user",
            "content": "What is quantum computing? Answer in one sentence"
        }
    ]
)
```

Replace `"your-project-id"` with your Google Cloud project ID. The response object is stored in `message`.